`agentpolicy shrink` is the command in the openshell-policy quickstart (anthropics/claude-quickstarts, NVIDIA OpenShell) that prints the starting network grants sessions stopped using. In the Run phase, which is production, it serves as a report: you run it without `--apply` and let a person decide what to remove. Movement in the other direction is also a human matter. When the agent needs more access, that is either a change to `policy.yaml` in a pull request or a return to the Discover phase in staging.